The footer of the portfolio-rebalance-review drift-analysis template in Anthropic's Claude for Financial Advisors plugin states the scope of the pass, gives a compliance instruction and marks the document for internal use:

```
*[Analysis only, per advisor request — model mapping, the draft rebalance plan and the rationale memo were not run this pass. | The model mapping and the rationale memo follow.] Run client-facing excerpts through /compliance before sharing. For internal use.*
```

One of the two bracketed alternatives is used, depending on the kind of pass.